Two conditions decide whether your internal systems can label claude.ai projects so that spend adds up by cost center. First, your organization has to be on Claude Enterprise. Second, it has to be among the Claude Enterprise organizations that are eligible for the feature. When both hold, access is already in place and no setting needs to be switched on, although an organization owner still creates the tag keys (categories such as `cost_code`) in claude.ai. The feature in question is the Admin API for project tags, which remains in beta.